$25,000 for Enterprise organizations and $2,500 for Team organizations with 10+ seats were the credit amounts that Anthropic stated in an article dated September 14, 2026, with an expiry date of October 1, 2026. To receive the credit, an organization had to activate Anthropic's beta Slack teammate and link it to GitHub. The product in question, and the one the credit was for, was Claude Tag.